Code that handles organization setting changes from the Claude Compliance API needs a branch for map values alongside booleans and strings. The Claude in Slack setting and the organization banner setting both report `previous_value` and `current_value` as `map[unknown]` or null, and either field may be missing. They come from `GET /v1/compliance/activities` as entries in the `updates` of a `ClaudeOrganizationSettingsUpdated` activity. The Slack entry has the `type` `"claude_in_slack_settings"`, and the banner entry has the `type` `"organization_banner_settings"`.